Much of the report for an eval hill-climbing loop on a Claude-powered app can be inferred from the result data, so little configuration is compulsory. A developer who wants something other than the inferred setup adds `metrics` and `perf_fields`. When the leading round is recorded in `best.round`, counting starts at 0 for the baseline run. The one thing that cannot be omitted is the division of cases, given as `train_ids` and `test_ids`. All of these fields belong to `_state.json`.